The aia-generation skill in Anthropic's ai-governance-legal plugin (claude-for-legal repository) runs either a fast track, meaning abbreviated treatment, or a full assessment. What qualifies for the fast track is defined in `~/.claude/plugins/config/claude-for-legal/ai-governance-legal/CLAUDE.md`. If that file sets no criteria, Claude defaults to the full assessment and asks the user which criteria to capture for next time. In doubtful cases it also runs the full version, since the skill holds that a mistaken fast track is worse than a thorough review of something low-risk.